An existing key management setup in Europe or Asia does not rule out using your own key with Claude Platform or Claude Enterprise, since the key can be located outside the US. Expect some added latency in that case: on these two products Anthropic handles every encryption operation in US regions. These location rules apply to customer-managed encryption keys (CMEK).